**Comparison: bad news, declined requests and good news in /draft-response**

Anthropic's customer-support plugin, found in anthropics/knowledge-work-plugins, includes the /draft-response skill for writing customer replies. Among its situation-specific approaches are three that deliver a decision or an outcome.

| | Bad news | Declining a request | Good news |
|---|---|---|---|
| Cases | Feature sunset, delay, can't-fix | Feature request, discount, exception | Feature launch, milestone, recognition |
| First step | Be direct and do not bury the news | Acknowledge the request and its reasoning | Lead with the positive outcome |
| Explanation | Give the reasoning honestly | Be honest about the decision and explain why without being dismissive | Connect it to the customer's specific goals or use case |
| Offer | Alternatives or mitigation | Alternatives when possible | Next steps to capitalize on the news |
| Last item | A clear path forward | An open door for future conversation | Genuine enthusiasm |

Bad news carries one further step, which is to acknowledge the impact on that customer specifically. The two unwelcome messages differ in their first step: bad news starts with directness about the news, while a refusal starts by recognizing what the customer asked for and why. Both offer alternatives, although for a declined request the skill qualifies this with "when possible".

The skill's tone spectrum, a table that pairs situations with named tones, covers some of these cases. Good news and wins are Celebratory, bad news is Candid, and delayed delivery has its own tone, Accountable. The remaining pairings are Professional for a routine update, Precise for a technical response, Urgent for an issue or outage, Executive for an escalation, and Precise again for billing or account matters.